**Q: We revoked an old CA on our Claude Enterprise MCP tunnel last week. The server certificate it signed is good for months yet. Is that certificate still acceptable?**

No. Being within its validity period is one requirement for a server certificate that you issue for an MCP tunnel in Claude Enterprise, and the issuer is another. The certificate has to be signed directly by a certificate authority (CA) that is active on the tunnel. Active means the CA has been added and is neither revoked nor expired. Your revoked CA no longer counts, so issue a new server certificate from a CA that is currently active on the tunnel.